Priya runs platform operations at a logistics startup. Each time a product team forms, she sets up its separate area of the company's Claude organization by hand, and she wants her onboarding script to do that step for her.

The Claude API has an endpoint for this in its beta organization API: Create Workspace. Her script sends a POST request to `/v1/organizations/workspaces`, with the new Workspace's name in the body:

```http
POST /v1/organizations/workspaces

{"name": "Route Planning"}
```

The endpoint accepts two optional headers. `anthropic-version` is a string, and `anthropic-beta` is an array of beta values. Priya needs a beta value only for certain fields; for example, the `inference_data_privacy` body parameter requires `efs-2026-10-01` in `anthropic-beta`.